**Mixing a screenshot and a logo in one Claude request**

Some images in a Messages API request have dimensions that matter, such as a screenshot you will click, while others, such as a logo, can shrink harmlessly. You can protect the first and leave the second on automatic resizing, because `transformations.oversized_image` is chosen block by block. The first block below is strict, and the second gets the default `"downsize"`.

```json
[
  {
    "type": "image",
    "source": { "type": "base64", "media_type": "image/png", "data": "..." },
    "transformations": { "oversized_image": "error" }
  },
  {
    "type": "image",
    "source": { "type": "base64", "media_type": "image/png", "data": "..." }
  }
]
```